Forty turns into a tabletop adventure, a game master app needs Claude to start narrating in a hushed tone because the party entered a crypt. The developer has been rewriting the top-level `system` field for each scene, and every rewrite invalidates the prompt cache for everything after it.

The Claude Messages API offers mid-conversation system messages on supported models. The app appends a message whose `role` is `"system"` to `messages` at the point where the instruction begins to apply. The tail of the array looks like this:

```json
[
  {"role": "user", "content": "We open the crypt door."},
  {"role": "system", "content": "Narrate in a quiet, tense tone from here on."}
]
```

The text counts as a system instruction. Because it lands after the cached prefix, the next request still reads that prefix from cache, provided the request enables caching with `cache_control`.